A developer who can't turn on the sandbox's `filesystem.disabled` setting from their own Claude Code settings files may be working under an organization policy. When the organization's managed settings explicitly choose to hide common credential locations like `~/.aws` and `~/.ssh` from sandboxed commands, the ability to enable `filesystem.disabled` belongs to managed settings alone. The policy that triggers this is `sandbox.credentials.preset` set to `"standard"` in managed settings, a key that needs Claude Code v2.1.341 or later.